"`status` and `is_error` cannot be sent together" is a 400 error from the Claude Messages API for a `tool_result` block that has both fields. Even `is_error: false` counts. Keep `status`, the field that async tools use, and remove `is_error`. For a result that failed, set `status` to `"failed"`. If an SDK helper sets `is_error` for you, build the block yourself without that helper.

```json
{
  "type": "tool_result",
  "tool_use_id": "toolu_example",
  "status": "failed",
  "content": "The build stopped at the test step."
}
```